**Sending `mcp_tool_listing` back in later requests**

An `mcp_tool_listing` block in a beta Messages API response contains the tools the server fetched from an MCP (Model Context Protocol) server. When continuing the conversation, send the assistant message back unchanged, with this block included. Later requests to `POST /v1/messages` then use the returned listing instead of asking the MCP server for its tools again. Code that rebuilds conversation history from text blocks alone would drop it.